**I review contracts in Word all day. How do I keep track of what Claude changed in a document?**

Claude for Word lists its tracked changes in one place, where you can accept or reject them. An expanded sidebar also shows the edits next to your chat with Claude, so if you have a question about a particular change you can ask it while looking at the edit.

Both features belong to the redesigned redlining that Anthropic announced on December 16, 2026. Redlining means marking up a document with tracked edits for someone to review. Anthropic said its aim was to make Claude's edits easier to follow, especially for legal teams working on contracts.